When an MCP (Model Context Protocol) conformance check fails, tooling can point back to the section of the specification behind it, and the conformance CLI can report how much of a given SEP is covered. Both abilities depend on the mapping from requirements to checks being stored as structured data. That mapping is the traceability file, the `sep-NNNN.yaml` document described in SEP-2484, a proposal created 2026-03-27.